**Q: I just took over our identity setup. Is there a way to see whether Claude seats come from our IdP groups, and whether newly synced users get emailed?**

Yes, both show up as boolean entries when you call `GET /v1/compliance/organizations/{organization_id}/settings` in the Claude Compliance API. For seats, read `sso_seat_tier_assignment_enabled`. True means members get their seat tier from their identity provider (IdP) groups, and the matching admin setting is "Assign seat tiers to IdP groups". For the email, read `scim_welcome_email_enabled`, which reports whether members receive a welcome email when directory sync (SCIM) adds them. Its admin label is "Send a welcome email to new members". The endpoint returns the enforced state after all policies are applied, which may differ from what the admin console has configured.